**Migration note: switching Claude models changes your coordinate math**

An application that draws boxes from Claude API responses depends on which model answered. Claude reports bounding boxes, click points and UI element positions as pixels in the image it processed, counted from the top-left corner. That image is your upload after any resize, and the resize threshold depends on the model's tier.

| Limit per image | Claude 4.7 and later (high-resolution tier) | Every other model (standard tier) |
|---|---|---|
| Long edge | 2576 px | 1568 px |
| Visual tokens | 4784 | 1568 |

Visual tokens measure how much an image costs to process. An upload inside both limits keeps its size, so the returned pixels apply to it unchanged. Anything larger is downscaled before Claude sees it, and the answer has to be converted back.

Before changing models, check two things.

1. **The tier constants follow the model.** The conversion clamps x and y to the resized width and height, then computes `x_original = x * original_width / resized_width`, with the matching formula for y. The resized dimensions must come from the limits of the model you called. Constants from the other tier raise no error, and every coordinate moves.
2. **Unexpected resizes can be made visible.** Add this field to the image block:

```json
"transformations": {"oversized_image": "error"}
```

With it set, an image that the API would have resized is refused with a 400 that names the size that fits. This helps when moving from a high-resolution model to a standard one, because uploads that used to pass untouched may now exceed 1568 px or 1568 visual tokens.